**MCP Tunnels on Helm and on Docker Compose: a side-by-side comparison**

MCP Tunnels (private beta) has two reference deployments, Helm for Kubernetes and Docker Compose. Both run cloudflared and the MCP Gateway, but they differ in where settings and credentials live.

*Configuration.* The gateway reads YAML in both cases. A Compose operator edits `config/mcp-gateway.yaml` directly. A Helm operator sets fields under `gateway.config.*` in the values file and leaves out `listen_addr`, `tls` and `tunnel_domain`, because the chart manages those three.

*Credentials.* Compose keeps them in the `tunnel-data` directory. On Kubernetes they are in a Secret named `mcp-tunnel`, which the setup Job creates.

*Teardown.* The sequence is identical on both platforms: get the tunnel ID, stop the deployment, archive the tunnel through the Tunnels API, and remove the stored credentials. The commands differ for three of the four steps.

| Step | Helm | Docker Compose |
|---|---|---|
| Stop | `helm uninstall mcp-tunnel -n mcp-tunnel` | `docker compose down` |
| Delete credentials | `kubectl delete secret mcp-tunnel -n mcp-tunnel` | `sudo rm -rf tunnel-data` |

Reading the ID, which comes before either of those, works like this:

```shell
# Helm
kubectl get secret mcp-tunnel -n mcp-tunnel -o jsonpath='{.data.tunnel-id}' | base64 -d

# Docker Compose
sudo cat tunnel-data/tunnel-id
```

The archive call between stopping and deleting is the same API request on either platform.

Helm users should watch for one trap. Since Helm did not create the credentials Secret, `helm uninstall` does not remove it. The Secret stays in the `mcp-tunnel` namespace until someone runs the `kubectl delete secret` command.